**Q: If we move our environment-creation script from the Claude API to AWS or Google Cloud, do we have to rewrite the JSON payload?**

The payload stays as it is. Examples for the beta Create Environment endpoint (`POST /v1/environments`) send an identical JSON body (`name`, `config`, `description`) on the Claude API, Claude Platform on AWS and Google Cloud (Anthropic managed). What changes is the URL, the authentication and how the workspace is given:

| Platform | Host | Authentication | Workspace |
|---|---|---|---|
| Claude API | `api.anthropic.com` | Bearer `$ANTHROPIC_API_KEY` | not set in the example |
| Claude Platform on AWS | `aws-external-anthropic.$AWS_REGION.api.aws` | AWS SigV4 | `anthropic-workspace-id` header |
| Google Cloud (Anthropic managed) | `claude.googleapis.com` | Bearer gcloud access token | in the URL path |

All three send `anthropic-version: 2026-10-21` and `anthropic-beta: managed-agents-2026-04-01`.